**Can't find saved API keys or editable plans in Claude Science. We run it in Cowork only. Did I miss a toggle?**

You didn't miss one for Cowork. Saved API keys and editable plans aren't part of Claude Science when it's used in Cowork only, which is the reduced option for Team and Enterprise organizations that keep **Chat and Cowork unified** switched off. Both features come with Claude Science (beta) under the recommended setup, where **Chat and Cowork unified** is on. If you need them, the change is an organization-level one. Be aware that turning on the unified setting can affect your whole organization, so an Owner should check who gets it first.